`sub`, the subject claim of a GitHub Actions identity token, packs two things into one string: which repository ran the workflow and what triggered it. Workload Identity Federation rules for the Claude API match against this string. Three formats are common:

| Trigger | `sub` format |
|---|---|
| Push to a branch | `repo:<owner>/<repo>:ref:refs/heads/<branch>` |
| Pull-request run | `repo:<owner>/<repo>:pull_request` |
| Environment-gated deployment | `repo:<owner>/<repo>:environment:<name>` |

A push to `main` in `your-org/your-repo`, for instance, yields `repo:your-org/your-repo:ref:refs/heads/main`.